**Q: Okta sign-in to Claude apps gateway, but the id_token has no email or groups. Misconfigured app?**

Not necessarily. Okta's org authorization server issues a thin id_token that leaves both out. Setting `userinfo_fallback: true` makes the gateway fetch them from `/userinfo`. Groups have two further conditions: you must request the `groups` scope, and the Okta app's groups claim filter must let them through. Here is the `oidc` (OpenID Connect) block from the AWS example `gateway.yaml`, a working example rather than a supported production deployment:

```yaml
oidc:
  issuer: https://example.okta.com
  client_id: 0oa1example2
  client_secret: ${OIDC_CLIENT_SECRET}
  allowed_email_domains: [example.com]
  userinfo_fallback: true
  scopes: [openid, profile, email, offline_access, groups]
```

Swap in your own issuer, client ID and email domain. On EKS, the secret reference is `${file:/secrets/oidc-client-secret}`.